At 6 p.m. a grocery chain's system hands Claude thousands of supplier product sheets to normalize, and a scheduler downloads the output exactly 30 minutes later. Some evenings there is nothing to download yet.

A fixed half-hour timer does not match the timing of the Message Batches API, which processes Messages requests asynchronously. The system handles each batch as fast as possible, and most batches complete within 1 hour, but that is a typical figure rather than a promise. Results become accessible when all messages have completed or after 24 hours, whichever comes first. A batch expires if its processing does not complete within 24 hours.

The developer should poll the batch's status instead of trusting the clock, allow up to 24 hours in the downstream schedule, and plan for the case where requests expire unprocessed.